Where an error surfaces in the Anthropic Go SDK depends on how the Claude API request was sent. If the call returns two values, a message and an error, the program checks `err` right away; that call is `client.Messages.New(ctx, params)`. If it returns a lone stream, the program reads the failure from `stream.Err()`; that call is `client.Messages.NewStreaming(ctx, params)`. In both, `params` is an `anthropic.MessageNewParams` and `ctx` is a context, the SDK's basis for cancellation.

```go
stream := client.Messages.NewStreaming(context.TODO(), params)
for stream.Next() {
	fmt.Printf("%+v\n", stream.Current())
}
if stream.Err() != nil {
	panic(stream.Err())
}
```